**Code intelligence for Kotlin in Claude Code**

A developer who wants Claude Code to have code intelligence, refactoring, and analysis for Kotlin can get them from a language server plugin. Anthropic publishes one for this language in its `claude-plugins-official` repository on GitHub, which is also the home of Anthropic's other own plugins for Claude. The Kotlin language server plugin there is named kotlin-lsp.